A user who has a name, tag, or external ID and wants to see the matching business in their own Middesk account needs a search followed by a report. The report covers whichever business the user means in full detail, with status, addresses, formation and review among the items. In the Middesk plugin for Claude, the component that handles both the search and the report is called `lookup`.